Can one upgrade checklist serve a whole product? The lead developer of a sports statistics site hopes so. Match recaps, a fan Q&A widget and a headline tagger all run on earlier Claude versions, and the team intends to move them to Claude Opus 5.6, Claude Sonnet 5.6 and Claude Haiku 5.5 respectively.

Claude Platform documents these three upgrades separately. There is a Claude Opus 5.6 migration guide, a Claude Sonnet 5.6 migration guide and a Claude Haiku 5.5 migration guide, each specific to its model and each about upgrading from previous Claude versions.

The team therefore picks the guide by destination model. The recap work follows the Claude Opus 5.6 guide, the widget follows the Claude Sonnet 5.6 guide, and the tagger follows the Claude Haiku 5.5 guide. The version numbers differ: Haiku is 5.5, while Opus and Sonnet are 5.6.